A hospital network's training coordinator, Devon, notices that staff each chat with AI alone and that nothing they learn carries over to the group. Leadership has asked Devon to explain why shared use would be better and what the team should do to get ready.

The Claude Academy resource "Building effective human-agent teams (beta)" addresses both parts of that request. It explores the benefits of moving from single-player to multiplayer AI, the shift toward people and AI agents working together as one team, and it explains how to prepare a team for that change. The resource is labelled beta. Devon finds it in the Claude Academy collection on human-agent teams, in the group titled "How human-agent teams work", and can use it for both the argument and the preparation plan.